`api.anthropic.com`, written without a scheme, is the default audience that Anthropic's MCP tunnel Helm chart (Claude Platform, research preview) uses for Workload Identity Federation. The Claude Console's federation-rule form proposes `https://api.anthropic.com` instead. Authentication fails unless the rule and the chart agree byte-for-byte. One fix is to enter `api.anthropic.com` on the rule. The other keeps the Console's suggestion and changes `values.yaml`:

```yaml
api:
  wif:
    audience: "https://api.anthropic.com"
```